**Our Bedrock customer profiles live in Claude Platform on AWS. Now we're adding Microsoft Foundry, so presumably we keep creating profiles in the same place?**

Not for Foundry. Claude Platform on AWS is an alternative home for user profiles (the records that attribute Claude requests to end customers) for Amazon Bedrock and Vertex AI traffic only. Profiles for Microsoft Foundry are created in a Claude API organization, so you'll need one of those for the new traffic. Foundry has no `/v1/user_profiles` endpoints of its own.

Check your deployments too, because Foundry attribution is limited to those hosted on Anthropic. Before sending any ID, link the organization that holds your Foundry resource to the Claude API organization with the profiles. Your Bedrock arrangement remains valid.